**We already pull the Compliance API into our SIEM. How much new plumbing does Access Transparency need? I've budgeted for another endpoint and another key.**

You need neither. Access Transparency, the record of human views of your data by Anthropic personnel, reuses what you have. Its `anthropic_access` activities arrive in your existing Activity Feed, under your existing Compliance Access Key. The audit, export and SIEM integrations that you built for the Compliance API continue to apply.

Setup work falls only on organizations whose Compliance API is off. They have to turn the Compliance API on and create a key in order to receive the events. Since your SIEM is already reading the Compliance API, that step is behind you.